Solar installers at a regional firm want an agent that drafts quotes using the company's own roof-measurement and pricing functions. The TypeScript developer has settled on Managed Agents, where the session runs the agent loop, and wants the SDK to execute those functions when asked. The open item is where to buy access to Claude.

The shortlist has two entries. Tool runner support for Managed Agents is listed for the Claude API and for Claude Platform on AWS, in beta and for all models. Amazon Bedrock, Amazon Bedrock (bedrock-runtime), both Google Cloud offerings and Microsoft Foundry list the tool runner for the Messages API only.

After picking one of the two platforms, the developer uses the TypeScript SDK's session tool runner, which runs the firm's tools for the session's custom tool calls. The Python and Go SDKs offer a session tool runner too.